**Single-shot `query()` and error results (Claude Agent SDK)**

A single-shot `query()` raises in Python, or throws in TypeScript, after it yields an error result such as `error_max_budget_usd`, the subtype for a turn that reaches the spend cap. The message loop therefore belongs inside try/except or try/catch. The budget-capped result arrives first, so its `subtype` and `total_cost_usd` are readable in the loop before the handler runs. The example targets Python SDK v0.2.127 and later (TypeScript: v0.3.219 and later).

```python
from claude_agent_sdk import query, ClaudeAgentOptions, ResultMessage


async def main():
    try:
        async for message in query(
            prompt="Audit every service in this repo for unhandled promise rejections",
            options=ClaudeAgentOptions(max_budget_usd=5.0),
        ):
            if isinstance(message, ResultMessage):
                print(f"{message.subtype}: ${message.total_cost_usd}")
    except Exception as error:
        print(f"Session ended with an error: {error}")
```